The approval screen in a coworking space's admin app appears only when the agent calls a function that the app's developer wrote. Another kind of tool call now needs sign-off too, nobody is prompted, and that call just sits there.

The filter is too narrow. In a Claude Managed Agents session created with async tools, any tool-use event can carry `evaluated_permission` set to `ask`, not only `agent.custom_tool_use`. The client allows or denies the call when that event arrives, without waiting for an idle that might never come. The reply in the Python SDK:

```python
client.beta.sessions.events.send(session.id, events=[{
    "type": "user.tool_confirmation",
    "tool_use_id": call.id,
    "result": "allow",  # or "deny"
}])
```

If the allowed call is a custom tool, the app starts it once the server echoes the confirmation. An approval holds only its own call, so async tools should stay off if all work must stop while a manager decides.